**Plugin activity types that replace skill types**

Three `claude_plugin_` activity types in the Claude compliance activity feed (`GET /v1/compliance/activities`) are recorded in place of their skill counterparts when a skill works as a plugin:

- `claude_plugin_version_created` replaces `claude_skill_version_created`.
- `claude_plugin_served_version_updated` replaces `claude_skill_served_version_updated`.
- `claude_plugin_security_scan_override_updated` replaces `claude_skill_security_scan_override_updated`.

The skill types cover, in order, a new version being created, an update to the version that members get, and an allowance despite a security scan's verdict or the revocation of that allowance.